A university IT team wants a report breaking Claude activity down by app and starts guessing the app from transcript wording.

The Compliance API for Claude Enterprise organizations already labels it. Each local session, run on a user's machine, has `product_surface`, which is `null` when the product was not recorded. Otherwise it holds one of these:

| Value | Product |
| --- | --- |
| `cowork` | Cowork in Claude Desktop |
| `claude_code` | Claude Code |
| `claude_science` | Claude Science |
| `claude_in_chrome` | Built-in chat of the Claude in Chrome extension |
| `office_agents/excel`, `office_agents/powerpoint`, `office_agents/word`, `office_agents/outlook` | Claude for Microsoft 365 |
| `office_agents/google_docs`, `office_agents/google_sheets`, `office_agents/google_slides` | Claude add-ins for the Google apps |
| `office_agents` | A Microsoft 365 or Google add-in, app unrecorded |

Grouping the results of `GET /v1/compliance/apps/sessions/local` on this field produces the report without downloading transcripts. Add a bucket for `null`.